**Q: Where do connector tokens live during a Claude Cowork remote session? Could a compromised agent steal them from its sandbox?**

Connector authorization tokens never enter the sandbox, according to Anthropic Deputy CISO Jason Clinton's "Zero risk isn't the job: a CISO's guide to agentic AI." In Claude Cowork's remote sessions, the agent loop runs in an isolated, temporary sandbox on Anthropic-managed infrastructure. Connector calls are made via a reverse proxy that injects the real credentials, so the sandbox never holds a credential that can be exfiltrated. Clinton describes this as an application of a principle that Anthropic holds constant: the environment an agent loop runs in should never hold a credential worth stealing.